Dimitra Wang expected copies of her Claude Platform Workspace's conversations to arrive in her company's own storage, but nothing has appeared. The setting to inspect is `inference_data_privacy.transcripts_storage` in the `BetaWorkspace` object, which the beta Create Workspace endpoint (`POST /v1/organizations/workspaces`) returns when `efs-2026-10-01` is in the `anthropic-beta` header and the feature is enabled. It controls where copies of the Workspace's transcripts and its cases go, cases being Anthropic's safety findings about those transcripts. If `type` is `internal`, there is no External Storage and no copies are made at all, which would explain the empty storage. If `type` is `external`, the copies go to the External Storage that `external_storage_id` names, so she should confirm that ID. Timing is another possible cause, since a recent change may not have taken effect yet.